# Decision guide: putting a chart on a slide with the `pptx` skill

When Claude builds a deck with `pptxgenjs` under Anthropic's `pptx` skill (anthropics/skills), these questions settle how a chart is made.

**Can PowerPoint draw this chart type natively?** If so, use `addChart()`. Only types with no native form, namely Sankey, network and chord diagrams, go in as images.

**Does it need a PowerPoint feature the library doesn't expose, such as a trendline or error bars?** Keep it native anyway. Compute the extra series yourself or post-process the generated OOXML; a rendered image is not the fallback.

**Is it a combo chart?** Pass `addChart()` an array of `{type, data, options}`. If a series uses `secondaryValAxis` or `secondaryCatAxis`, the chart options need both `valAxes` and `catAxes`, with two entries in each. Supplying only `valAxes` is not enough. Without both, the library writes axis ids that it never declares, and PowerPoint drops the chart and reports a corrupt file.

**Is it a stacked bar or column chart?** Then `dataLabelPosition` is limited to `ctr`, `inEnd` or `inBase`, because `outEnd` corrupts the file.

**Has it been styled?** Defaults come out bare, with no title, no data labels and a dated palette. Set `showTitle` with `title`, `showValue: true` with `dataLabelPosition`, and `chartColors` from your palette. Quiet the frame with `catAxisLabelColor`, `valAxisLabelColor`, `valGridLine: { color, size }`, `catGridLine: { style: "none" }`, and `showLegend: false` when there is a single series.

**Has it been checked?** After `writeFile()`, run:

```
python scripts/office/validate.py deck.pptx
```

It reports many of the chart and slide-XML faults that PowerPoint refuses or repairs, including the stacked-label and secondary-axis faults above, and names a fix for each. Apply those fixes in the generator script, not by hand-editing the packed XML.